A freelance developer building a bakery's landing page keeps getting designs from Claude that look like every other AI-made site, and she wants one short block of instructions to fix that. Anthropic's article "Improving frontend design through Skills" (November 12, 2025) offers a general-purpose prompt of roughly 400 tokens, wrapped in `<frontend_aesthetics>` tags. It gives Claude targeted guidance on four design dimensions: typography, color and theme, motion, and backgrounds. Anthropic describes it as compact enough to load without bloating context, even when loaded as a skill, a document of instructions that Claude reads on demand. Its typography line reads:

```
- Typography: Choose fonts that are beautiful, unique, and interesting. Avoid generic fonts like Arial and Inter; opt instead for distinctive choices that elevate the frontend's aesthetics.
```

For the bakery page, that line steers Claude away from Arial and Inter and toward a distinctive typeface.